Priyanka runs product for a small language-tutoring app built on the Claude API. Reviewing the team's roadmap, she wants to know whether Anthropic has shipped anything that helps when a request gets turned down, and how mature that help is.

Anthropic announced a relevant change on July 24, 2026, labeled as a beta. The Claude API's `fallbacks` parameter gained a default mode, which applies Anthropic's recommended fallback models by refusal category. A fallback model is the model on which a declined request is retried, and the category of the refusal determines which model Anthropic recommends.

Her engineers would turn the mode on by setting `fallbacks` to `"default"` and sending the `server-side-fallback-2026-07-01` header. On the roadmap, Priyanka records the item as a beta feature announced on July 24, 2026, and notes that a refusal stands when its category has no recommended fallback.